**The shortest route to the exemption on Claude Platform**

An organization that already has Legacy zero data retention, serves internal use and doesn't have HIPAA readiness turned on can call supported Covered Models under that arrangement once it has the data retention exemption. If its approved company wants nothing further, it marks the organization **Internal use** in the Verification Portal and ends setup there, accepting nothing. On Claude Platform, this path is known as finishing Enterprise Frontier Safeguards (EFS) setup without the terms. EFS itself is in beta.